**Is there a way to just ask Claude questions about what's in my ClickHouse Cloud databases?**

Yes. The Claude marketplace lists a ClickHouse connector, described there as a way to "Query and explore your ClickHouse Cloud data." It connects Claude to your ClickHouse Cloud databases, and you then work with that data through natural conversation. According to the listing, you can browse organizations, services, databases and table schemas, and you can run read-only SQL queries to get analytical answers. The same connector also lets you monitor service backups, review billing costs and inspect ClickPipe configurations. The marketplace page has an "Add to Claude" link for adding it.